`config.type: "self_hosted"` is one of the two possible types for a Claude Managed Agents environment. With it, tool execution (bash commands, file operations, code) moves to infrastructure that the developer runs. The only other value is `"cloud"`, under which the session's container runs on Anthropic's infrastructure. The agent loop is a separate matter from tool execution: it runs on Anthropic's orchestration layer, while the container is the workspace in which the agent's tools execute.